**The Auto-open Claude settings when `auto_open.default_on` is set**

**Auto-open Claude** is the group in the add-in's settings where a user of Claude for Excel, PowerPoint, or Word controls whether files reopen Claude automatically. It still works after an admin lists `auto_open.default_on` in the `disabled_features` key, which only turns the default off. **In files where you've opened Claude** turns auto-open back on for the user's own files, and **In this file** turns it on for one file. A choice the user had already made with **In files where you've opened Claude** stays in force on their device.